**Keeping participant videos in step with a Zoom session**

Rendering a video when a participant turns it on, and detaching it when that participant stops or leaves, is the application's responsibility in the Zoom Video SDK for Web. The app does this by listening for events with `client.on()` and reacting to each one. The Zoom plugin's reference in anthropics/knowledge-work-plugins labels the requirement "CRITICAL - Event Driven". Cleanup after a departure looks like this:

```javascript
client.on('user-removed', (payload) => {
  const { userId } = payload;
  stream.detachVideo(userId);
});
```